**Comparing branches and picking a computer at claude.ai/code**

Away from his desk, Rafael follows a session on his office machine through Remote Control at claude.ai/code. He wants to see how the session's work differs from the release branch, and until now he opened GitHub in another tab to work it out.

Claude Code 2.1.341 (December 9, 2026) added "Compare against" for Remote Control, in a session's Changes pane at claude.ai/code. It compares the session's pushed commits with another GitHub branch. Rafael makes sure that the commits are pushed, opens the Changes pane and uses "Compare against" with the release branch.

The same release improved choosing where a new session starts at claude.ai/code: you pick a computer first, then one of its folders.